**Do I have to parse all of Claude's stream events myself just to get the words? And I assumed each chunk is a whole word or phrase.**

You don't need to parse them in Python, and that assumption will cause bugs. A streamed Messages API reply consists of events, many of which only describe the reply, such as where it starts and ends. In the Anthropic Python SDK, `stream.text_stream` reads every event and passes your code just the text:

```python
with client.messages.stream(...) as stream:
    for text in stream.text_stream:
        print(text, end="", flush=True)
```

The `...` represents your `model`, `max_tokens`, and `messages` arguments. Text travels in `content_block_delta` events, and one of those events can stop in the middle of a word, so don't treat a chunk boundary as a word boundary.